A field such as `caller` can disappear when output from the Claude API is sent back in a later request, if the code reconstructs the content from typed properties. Keeping every wire field intact means moving the underlying JSON over instead. The Anthropic SDK for C# makes this possible because its models are raw-JSON-backed, through `RawData` and `FromRawUnchecked`, and the CLAUDE.md guide in anthropics/anthropic-sdk-csharp tells contributors to relay data that way.